**Flight tools and hotel tools in the SlickTrip plugin, compared**

The SlickTrip plugin for Claude offers live-price search for both flights and hotels, and many of its tool names come in flight-and-hotel pairs.

| Flights and seats | Hotels |
|---|---|
| `search_flights` | `search_hotels` |
| `track_flight` | `track_hotel` |
| `price_calendar` | `hotel_price_calendar` |
| `add_flight_bucket_list` | `add_hotel_bucket_list` |
| `booking_options` | `hotel_booking_options` |

Several tools have no partner of matching name. The flight side adds `search_return_flights`, `flight_lookup`, `route_airlines`, `seat_availability` and `track_seats`, bringing that group to ten. The hotel side adds `hotel_details`, for a total of six hotel tools.

Seats are a flight-side feature: a user can check which seats are still open on a particular flight. SlickTrip also lays out a route's cheapest days on a calendar and reads trips that someone else has shared with the user.

Both sides end the same way at purchase time. SlickTrip takes no payment and sells no tickets. For a flight itinerary or a hotel stay alike, it shows which sellers are offering it at that moment and passes the user to the airline's or seller's own checkout to complete the purchase.